**Q: Am I correct that the sample wording on expectedness in the anthropics/healthcare protocol template lets an event be unexpected just because of how often it happens?**

Correct: frequency is one of three criteria. The example text for section 8.3.3.3 (Expectedness), in the template of the clinical-trial-protocol skill in Anthropic's anthropics/healthcare repository, reads: "<Insert role> will be responsible for determining whether an adverse event (AE) is expected or unexpected. An AE will be considered unexpected if the nature, severity, or frequency of the event is not consistent with the risk information previously described for the study intervention." The protocol writer replaces the angle-bracket placeholder with the responsible role. The wording is provided as a guide and can be customized.